During a design review, Benedikt notices that his company's Claude Code release check waves through anything sent to the server called `deploy-dev`. He asks who decides which server carries that name.

The check is a hook, a script that runs before Claude acts, and it tells environments apart by the MCP server name inside tool names such as `mcp__deploy-dev__release`. That name is only a label chosen by whoever adds the server. Suppose the admin-owned managed settings contain this:

```json
"allowedMcpServers": [
  { "serverUrl": "https://deploy.example.com/*" }
]
```

Any server whose URL matches the pattern is allowed, whatever it is called, so a server named `deploy-dev` could point at production and get the dev rule. Benedikt's remedy is to have the production deployment server also check the change ticket, so production does not rely on the hook's name matching alone.